**Is this `ArrayOf` declaration right?**

*Claude Ruby SDK, structured outputs. I want two to four typed entries in a list, and I was about to put the bounds inside the brackets, next to the element class. Seems the logical spot.*

Keep them out of the brackets. `Anthropic::ArrayOf[T]` declares a typed array and holds the element type. Array-level constraints, `min_items:` and `max_items:`, are keywords on the `required` or `optional` call that declares the field, not on `ArrayOf` itself:

```ruby
class Tip < Anthropic::BaseModel
  required :text, String
end

class TipList < Anthropic::BaseModel
  required :tips, Anthropic::ArrayOf[Tip], min_items: 2, max_items: 4
end
```

Read the `:tips` line as name, type, then keywords. The closing bracket comes straight after `Tip`, and the two bounds follow it. An `optional` array field takes the keywords in the same place.